Noor is writing an internal tool that draws a timeline for each meeting Claude's note-taker attends. With only start and stop events, the timeline cannot show whether the assistant ever got into the call.

The missing events come from `meeting_assistant_updated` in the Compliance API activity feed. This activity records that the Claude Meetings assistant joined a meeting, did not join it or left it, was asked to pause or resume, or was told whether to treat an external guest as a colleague in the meeting.

```
GET /v1/compliance/activities?activity_types[]=meeting_assistant_updated
```

Its `action` field says what changed: `joined`, `join_failed`, `ended`, `paused`, `resumed`, `guest_trusted`, `guest_trust_removed` or `unspecified`. Noor groups the records by `meeting_assistant_id`, which identifies one run of the assistant, orders them by `created_at`, and draws one marker per `action`.